An operations lead maintains an internal catalog of every integration his company uses, and each entry must name the exact tools that the integration exposes. The support team has asked to bring Pendo's product analytics into Claude, so he needs a precise inventory before writing the entry.

The Pendo connector for Claude provides eleven tools, shown on its marketplace listing at claude.com/marketplace/plugins/pendo:

```
accountMetadataSchema
accountQuery
activityQuery
guideMetrics
list_all_applications
pes
searchEntities
segmentList
sessionReplayList
visitorMetadataSchema
visitorQuery
```

He copies the names as written, since the style is not uniform: `list_all_applications` uses underscores, `pes` is a short lowercase name, and the other nine use camel case. Two names begin with `account` and two with `visitor`, and three end in `Query`.